# How to create an MCP tunnel with the Anthropic Terraform provider

The `anthropic_beta_tunnel` resource manages an MCP tunnel, the mechanism that lets Anthropic reach MCP servers inside a private network. These steps cover creating one.

**1. Confirm that your organization is enabled.** Tunnels function only for organizations that Anthropic has enabled.

**2. Authenticate with the right kind of credential.** Tunnel management needs a workload identity federation token whose scope is `workspace:manage_tunnels` or `org:admin`. API keys do not work here, and neither do `ant auth login` logins; the API refuses both. Check the workspace as well, because the new tunnel belongs to the workspace of the token you use.

**3. Write the resource block.** None of the resource's arguments is required. The three it accepts, `betas`, `deletion_protection` and `display_name`, are all optional, so a short configuration is enough:

```terraform
resource "anthropic_beta_tunnel" "example_beta_tunnel" {
  display_name = "Internal MCP servers"
}
```

Both `example_beta_tunnel` and `"Internal MCP servers"` are example values to replace with your own.

**4. Apply the configuration** with `terraform apply`.

**5. Fetch the tunnel's token separately.** Two tokens are involved. The workload identity federation token from step 2 is the credential for managing the tunnel, while the tunnel also has a token of its own. That second token is not an attribute of `anthropic_beta_tunnel`, so Terraform does not store it. Get it from the Console or the API.